A recruiting tool renames each screening conversation once the candidate's role is known. A developer adds one more field to that same request, to attach a credential store that was forgotten at the start, and the request is now rejected. The call is UpdateSession in Claude Managed Agents (beta): `POST /v1/sessions/{session_id}`, or `client.beta.sessions.update` in Python.

UpdateSession can change a session's `metadata` and `title`. It can also change `agent.tools` and `agent.mcp_servers`, but only while the session is `idle`, and it can change or remove a `budget` that the session already has. The field `vault_ids`, which lists the session's vaults of credentials, is create-only and is rejected on update. The fix is to drop `vault_ids` from the rename request and pass it in CreateSession (`POST /v1/sessions`). Raw HTTP calls need `anthropic-beta: managed-agents-2026-04-01`.